**Does Origin miss the Claude chats our staff have on claude.ai?**

*I thought Origin only tracked AI agents on endpoints, so our Claude Enterprise usage in the browser would never show up there.*

It can show up. Origin provides endpoint observability for agentic AI: every AI agent on your fleet, what it did, and where your AI spend goes. Through the Claude Compliance API, the interface that lets security platforms monitor Claude activity, Origin adds Claude Enterprise usage from claude.ai and Claude Desktop. That usage is attributed to each user and folded into the same record as the agents Origin observes. Your Primary Owner needs to enable the Compliance API before you follow the Origin setup guide.